**Q: Which URL path do the Claude Messages API's data handling terms attach to? One route or several?**

One route: `/v1/messages`. That is the only applicable endpoint for the data handling terms of the Messages API, the Claude Platform interface for prompting a model directly.

Two statuses go with that endpoint. It is eligible for zero data retention, with restrictions that apply to a group of models called Covered Models, and that eligibility describes standard API calls for generating Claude responses. It is also eligible for HIPAA readiness. Because the entry names `/v1/messages` alone, don't read it as a statement about any other Claude Platform endpoint.